A web tool's own `allowed_domains` setting in Claude Managed Agents holds the sites that `web_search` or `web_fetch` is meant to use, and it is filled in whenever those sites are known in advance. If the environment's `networking` is `limited`, the same sites also belong in the environment's `allowed_hosts`. That second list has a wider reach: a site added to `allowed_hosts` becomes accessible to the sandbox where the agent's tools execute, in addition to the web tool.